**Registered a bucket yesterday, attaching it today**

*Yesterday I registered our storage bucket for Enterprise Frontier Safeguards (EFS), which we'll offer to customers. Today I attach it to a workspace. Is either step irreversible?*

Today's step has a permanent effect. Attaching a bucket turns on Access Transparency, the Compliance API record of Anthropic personnel's access to your data, for that workspace for good. Registration alone didn't turn it on. Three other actions do, on new and existing workspaces alike: turning on EFS, turning off Anthropic Human Review, and attaching a customer-managed key.

Anthropic can refuse a bucket or key attachment while Human Review is on. These rules cover the organization carrying your customers' traffic on Claude Platform, Claude Platform on AWS, and Claude Models on Google Cloud (Anthropic managed).